**Why a past period's cross-organization total can shift or fall short**

Two reports on the same past month can disagree if child organizations joined or left the parent between the requests. A newcomer brings its pre-joining usage along, while a departed organization's usage disappears entirely. A total can also be short with no warning in the response, since any child with HIPAA readiness enabled is omitted. These rules govern parent-organization reports in the beta Usage and Cost Analytics API for Claude, where membership is determined when the request is made.